Returning a custom tool's output to an agent in Claude Managed Agents (beta) takes two types in Java: one that describes the result and one that packages events for sending. A result goes out only after the permission check, which means confirming an `ask` before execution and leaving a `deny` unrun and unanswered. The two types live side by side in the beta session events package of the Anthropic Java SDK. The result type is `BetaManagedAgentsUserCustomToolResultEventParams`, and the packaging type is `EventSendParams`.

```java
import com.anthropic.models.beta.sessions.events.BetaManagedAgentsUserCustomToolResultEventParams;
import com.anthropic.models.beta.sessions.events.EventSendParams;
```